A developer who has already run many sessions with Claude Fable 5 does not have to begin with an empty notes store. One prompt can turn that history into lessons: ask the model to look back over the earlier sessions, delegate the search for core themes and lessons to subagents, write the results to a location that the prompt names, and consult that location from then on. This review step is how a memory system gets bootstrapped.